**Q: Haloo in Claude exposes only a couple of tools, right? What are they called?**

Right, there are two. The Haloo Trademark Clearance listing in the Claude marketplace names these tools:

- `get_clearance_report`
- `search_trademark`

They are what Claude is given when it connects to Haloo for trademark clearance workflows. As a user, you describe the job to Claude, for example by asking it to run a clearance search for a new brand name. According to Haloo, every search yields a ranked retrieval set with conflict scores and an editable clearance memorandum.